**My stream times out after a few quiet seconds with strict tools on Claude Sonnet 5.6, and sometimes a tool call looks half finished. What's going on?**

When you stream structured outputs or strict tool use from Claude Sonnet 5.6, output comes in larger pieces, and the gap between events can reach 30 seconds. A short idle timeout can trip during those gaps, so raise it to allow for them.

For the partial call, look for its `content_block_stop` event. A tool call that never received one is unfinished: discard it, don't execute it, and don't include it in the next request. A stream with such a call can finish with an `error` event, so your handler should be ready for that ending too.